**Q: We have a pile of loose Zoom whiteboards that I want to tidy into projects. How do I put them in a project through the API, and how do I take them out again?**

Both actions use one path in the Zoom Whiteboard API, and the HTTP method decides which one happens. The Whiteboard reference in the Zoom plugin, a partner-built Claude plugin in Anthropic's knowledge-work-plugins repository, lists them under the Project tag:

```
POST   /whiteboards/projects/{projectId}/whiteboards
DELETE /whiteboards/projects/{projectId}/whiteboards
```

POST moves whiteboards to a project, and its operation ID is `Movewhiteboardstoproject`. DELETE removes whiteboards from a project, and its operation ID is `Removewhiteboardsfromaproject`. The project is identified by `{projectId}`, and the path is relative to the base URL `https://api.zoom.us/v2`.